# Decision guide: how much control do you need over a Claude Code task?

The Claude Code champion kit, Anthropic's guide for people who help their team adopt Claude Code, includes a quick-reference sheet. It collects the techniques that most reliably take someone from a first trial to daily use, and it is meant to be pinned in a team channel or shared on its own. Three of its entries deal with staying in control of a task.

| Your situation | Technique | What happens |
| --- | --- | --- |
| You want to see the approach before files change | Press **Shift+Tab** for plan mode | Claude describes the intended changes and executes them only after your approval |
| You want a small, contained edit | Ask for a diff, or write "only change X" | Claude Code keeps to the scope you stated |
| The task will run long and you want to work elsewhere | Configure a Stop hook | A desktop notification arrives when the task completes |

**Plan mode or a scope statement?** Plan mode suits a task where you want to judge the approach before it is carried out. A scope statement suits a task where you already know the boundary. The condition matters: Claude respects scope when scope is stated, so write the limit into the prompt instead of leaving it implied. Nothing stops you from using both on one task.

**What else is on the sheet?** The other four techniques are giving context through @-references such as `@file`, generating `CLAUDE.md` with `/init`, saving workflows as skills, and pasting failures back to Claude.